A "triage agent," as Anthropic describes it in "Preparing your security program for AI-accelerated offense," is a model placed at the front of a security team's alert queue. It gives every inbound alert an automated first-pass investigation before a human sees it. The agent has read-only access to the Security Information and Event Management (SIEM) platform and a well-scoped set of query tools, and Anthropic says it can direct attention to the alerts that most need human judgement.